**Build or integrate: monitoring Claude API usage and cost**

A team that wants to watch its Claude API spending can write its own reporting code or connect a partner observability platform.

Partner integrations are ready to use and need no custom code. They supply dashboards, alerting and analytics, and each has its own focus:

- **CloudZero** is a cloud intelligence platform for tracking and forecasting costs.
- **Datadog** offers LLM Observability with automatic tracing and monitoring.
- **Grafana Cloud** has an agentless integration with out-of-the-box dashboards and alerts.
- **Harness** is a FinOps platform for cloud and AI cost management.
- **Honeycomb** provides advanced querying and visualization through OpenTelemetry.
- **Tempo** attributes usage and cost to Jira work items.
- **Vantage** is a FinOps platform for LLM cost and usage observability.

Custom code can draw on the Usage and Cost API, a legacy API supported for Claude Console organizations. Its data gives exact token counts and usage patterns beyond response token counting alone, and finance and accounting staff can match it against internal records to reconcile with Anthropic billing. Engineers can build alerting on it, track product performance, and check whether a system change helped. They can also tune prompt caching or individual prompts so that allocated rate limit capacity is spent efficiently, and run analysis deeper than the Claude Console allows.

For custom code that starts today, the Usage and Cost Analytics API (beta) is the recommended API for new integrations.